A contractor building comment screening for a hobby forum has the forum's written rules and a few sample posts. She needs the order of steps that gets from prose to a verdict she can explain to the moderators.

The Claude Cookbook guide "Content policy enforcement with Claude" gives that sequence in Python. Here `dom` holds the domain's policy text, extraction schema and context schema, and `s` is one sample:

```python
doc, attempts_ = compile_policies(dom["policies"], dom["schema"], dom["context"])
assert not validate_document(doc, dom["schema"], dom["context"])
f = extract_fields(s["submission"], dom["schema"], doc.get("derived_fields", {}))
v = evaluate(doc["rules"], f, s["context"])
print(v.explain())
```

`compile_policies` has Claude turn the policy into JSON rules, and `validate_document` must return nothing. `extract_fields` makes one Claude call to pull typed fields, including any model-judged derived fields. `evaluate` applies the rules without a model, and `explain()` prints the decision, the rules that fired, and expected versus actual values.